**A counter file that sometimes comes back cut off**

Oleg runs three Claude Code sessions side by side. His add-on keeps a running task count in one JSON file that all three sessions update. Now and then a session reads half a file and fails to parse it, so he wrapped the read in a retry loop.

The cause is the method his mod (a Claude Code plugin with hooks) uses to save. The mods API method `$.fs.write` isn't atomic: it replaces the file's content in place. Another process, such as one of his other sessions, can read the file while it is only partly written.

The mods API has a better home for this data. Anything that several sessions change should be kept in `$.store`. Oleg moves the count there and finds the available methods by searching the mod type declarations for `store: {`.